An HR coordinator at a design agency checks each week whether new hires have Claude accounts. He has been asking an Owner to read the list aloud over a call. He needs to see who is in the organization but should not be able to remove anyone by accident.

On a Claude Enterprise plan, the Members page in organization settings is opened by the User Management admin permission, at View or Manage, on a custom role (a set of permissions that applies to members whose role is "Custom"). View is the right level for him: the page appears read-only, so he can't add, edit, or remove members. If he later takes over onboarding, Manage would let him invite members, change member roles, remove members, and manage pending invitations.